**An MIT-licensed option for macOS agent control**

For anyone checking the license and footprint of a macOS automation server before adopting it, the relevant details are an MIT license, a focused Python package and minimal setup. Those are the terms in which the Claude marketplace listing describes MacOS-MCP, the lightweight, open-source MCP server that links AI agents to the macOS operating system.